Keeping a Bedrock bearer token out of Java source files is straightforward with Anthropic's Java SDK: set the token in the `AWS_BEARER_TOKEN_BEDROCK` environment variable and let the client read it. The SDK treats Amazon Bedrock as a backend of `AnthropicOkHttpClient`, set with `.backend(...)` on the builder. The call that reads the variable is `fromEnv()` on `com.anthropic.bedrock.backends.BedrockBackend`.

```java
// AWS_BEARER_TOKEN_BEDROCK is set in the environment
AnthropicClient client = AnthropicOkHttpClient.builder()
    .backend(BedrockBackend.fromEnv())
    .build();
```